Should the street-food market open tonight? The organisers want to put that question to Claude through a Go service, which means letting Claude call the service's weather function.

The Go SDK's beta tool runner, which executes tools when Claude asks for them, takes tools built by `toolrunner.NewBetaToolFromJSONSchema`. Its three arguments are the name, the description and a handler function. It returns the tool and an error, which the documented program checks straight away. Two imports are involved: the client package and the `toolrunner` package.

```go
import (
	"log"

	"github.com/anthropics/anthropic-sdk-go/v2"
	"github.com/anthropics/anthropic-sdk-go/v2/toolrunner"
)

// inside main
getWeather, err := toolrunner.NewBetaToolFromJSONSchema(
	"get_weather",
	"Get the current weather in a given location.",
	handler,
)
if err != nil {
	log.Fatal(err)
}
```

Here `handler` is your function taking a `context.Context` and an input struct, and returning `(anthropic.BetaToolResultBlockParamContentUnion, error)`.